Each night, an online marketplace classifies thousands of new listings with Claude, and every request carries the same lengthy category guide. The engineer assumes he must pick one saving: cheaper rereads of the guide or the discount for work that can wait. His spreadsheet applies only the larger of the two.

No such choice is required. Prompt caching multipliers stack with other pricing modifiers on Claude Platform. Prompt caching reuses stored prompt content, with writes at 1.25x (5-minute) or 2x (1-hour) the base input price and reads at a multiplier that varies by model. The Batch API processes requests asynchronously at a 50 percent discount on input and output tokens. The spreadsheet should apply both.

Stacking also works upward. On Claude 4.6 and later models, the 1.1x data residency multiplier for US-only inference combines with the cache multipliers too.